The type parameter of `parse()` is where the Claude Rust SDK learns the output type for structured outputs, the Claude API feature that returns JSON matching a schema. The request builder isn't given the type. The SDK takes the schema of the named type, transforms it, and sends it as `output_config.format`.

```rust
let response = client.messages().parse::<ContactInfo>(params).await?;
```

In this line `ContactInfo` is a struct that derives `Deserialize` and `JsonSchema`, and `params` comes from `MessageCreateParams::builder()`.